The owner of an online language school is planning next quarter's advertising and has to decide how to divide the money among her campaigns. She wants a recommendation that rests on what a signup is worth to her business.

The ads-budget-allocation skill fits her request. It belongs to Ads Reporting & Optimization, a plugin by Automations.app in the Claude marketplace, and it is meant for cases where budget allocation recommendations are the primary task. Its instruction to Claude reads: "Use mature, comparable economics and business conversion value."

For her plan, that sets the basis of the recommendation: economics that are mature and that can be compared across campaigns, together with the value of a conversion to the business. The plugin's 18 skills are read-only, and this one concerns recommendations about allocation.